# Decision guide: planning an MCP tunnel for claude.ai

An MCP tunnel makes a private Model Context Protocol (MCP) server usable from claude.ai as a custom connector in Claude Enterprise. Work through these questions in order, because the first one can end the project.

**Does your organization's compliance configuration allow tunnels?**
Check this before any engineering work. MCP tunnels in claude.ai are unavailable under certain compliance configurations, and the HIPAA configuration is among them. If your organization runs under one of these, the remaining questions do not apply.

**Where will the tunnel stack run?**
The stack is a few containers from Anthropic's published images, deployed inside your network. One deployment in a cluster or on a host is called an install.

| Environment | Deployment tool |
|---|---|
| Kubernetes cluster | Helm |
| Linux host | Docker Compose |

A team that already operates Kubernetes would follow the Helm path, while a team with a Linux machine and no cluster would follow the Docker Compose path. Each path ends with a test of a tool call through the connector.

**Who supplies the certificates?**
The stack's `setup` component creates the server certificate for `mcp-proxy`, the component that matches request hostnames to routes, along with the certificate authority (CA) that signs it. Unless you bring certificates of your own, `setup` relies on the tunnel certificate API, which has beta status. A team that accepts a beta API can let `setup` create and renew the certificate. A team that wants to avoid that API should plan to use its own certificates.